Searching meetings through the Zoom MCP server needs an access token that holds the scope `meeting:read:search`, while retrieving a meeting's assets needs a different one, `meeting:read:assets`. The Zoom plugin for Claude, found in the anthropics/knowledge-work-plugins repository, records both as required by the server. The first scope belongs to the tool named `search_meetings`, and the second belongs to the tool named `get_meeting_assets`.